Once a dataset has been profiled, the analyst still has to decide what to examine next. Possible next steps include tracking a metric over time split by a dimension, digging into a skewed column's distribution to understand its outliers, investigating a column with quality problems, correlating one metric with another, or building cohorts from a date column and a status column. These five are the example patterns in the last workflow step of `/explore-data`, a skill in the data analyst plugin of Anthropic's knowledge-work-plugins repository, which instructs Claude to propose 3-5 specific follow-up analyses.